**Porting an async tools client from Python to Java, PHP, C# or Go**

Moving a Claude Managed Agents (beta) client to another SDK language changes how two field names are written. To turn on tool calls that run while the agent keeps working, Java and PHP code sets `asyncTools`, whereas C# and Go code sets `AsyncTools`; both correspond to `async_tools`. To learn whether a tool call awaits confirmation, Java and PHP code reads `evaluatedPermission` on the call's event, and C# and Go code reads `EvaluatedPermission`; both correspond to `evaluated_permission`.